A graduate student named Tomas pressed `Esc` by reflex while Claude Code was counting down to the reset of his claude.ai usage limit. He went for a walk expecting his data-cleaning script to be finished, and came back to an idle session.

The keypress cancelled the wait for the reset, which is part of Claude Code's automatic continue feature (v2.1.234 or later, interactive sessions with a claude.ai subscription). After a cancel, nothing continues until Tomas acts. He can send a prompt, or he can run `/rate-limit-options` and pick the row that starts **Wait here, then continue automatically** to begin waiting again.

Claude Code won't start another wait on its own during the same reset window, so leaving the session alone after a cancel does nothing. The cancel isn't permanent, though: the next reset window starts fresh.